Hiroshi manages marketing for a language school. Plenty of people see its pages in search results, few click, many who arrive leave quickly, and he cannot tell which channel deserves credit for the enrollments that do come in.

His three puzzles line up with what the Analytics & Search Console Skills plugin from Automations.app says it diagnoses: bounce rate, CTR (click-through rate) and attribution. The plugin is listed in the Claude plugin marketplace and works with Google Analytics 4 (GA4) and Google Search Console. The weak clicks are a CTR question, the quick exits a bounce rate question, and the credit for enrollments an attribution question.

The plugin also covers testing. It uses Poptin "when relevant to test what drives qualified leads, purchases, and revenue," so Poptin comes in conditionally, where such a test fits the case.